Someone asking Claude for generative art through this skill is meant to receive both an explanation and a working piece. The explanation describes the generative aesthetic in markdown or text and is called the Algorithmic Philosophy. The working piece is one self-contained, interactive HTML file, whose starting point must be the template `templates/viewer.html` rather than a blank page. This pair of outputs is what the algorithmic-art skill in the anthropics/skills repository specifies.